**Worked example: building a TAM slide from three estimates**

Suppose Claude is populating a market sizing slide, also called a TAM (total addressable market) slide, with three research documents in hand that estimate the same market differently. The steps follow the Content Mapping Reference of the pitch-deck skill in Anthropic's anthropics/financial-services repository.

**Inventory.** Claude first lists all the available data. For this slide the market size figures and ranges, the growth rates (CAGR, or compound annual growth rate, and YoY, or year over year), and the citations and dates matter most directly. The same list also covers company names and descriptions, segment definitions, financial metrics and footnote content. The slide's needs go into a table with the columns Template Section, Required Data and Source Location.

**Layout.** Such a slide typically shows current size with its year, CAGR with its period, a projection with its target year, a source-by-source table, consensus figures and key takeaways, with a citation for each data point. With the reference's example headers, the table takes this shape:

| Source | [Base Year] Size | CAGR | [Target Year] Projection |
|---|---|---|---|
| First document | … | … | … |
| Second document | … | … | … |
| Third document | … | … | … |
| Consensus | … | … | … |

Each estimate occupies its own row. The bottom row has to be calculated from the three above it; copying one document's figures would not be a consensus.

**Verification.** Four checks close the work. All figures must match the original documents, the consensus must be calculated correctly, projection years must be consistent across all figures, and the projections must match when verified manually with the CAGR formula.